An intern at a meal-kit company has been handed a folder of customer research and told to get a summary out of it by Friday. She has ten minutes with her manager today and wants to know what to find out while she can.

If she uses the synthesize-research skill, from the product-management plugin in Anthropic's anthropics/knowledge-work-plugins repository, four answers are worth collecting. While gathering inputs, the skill tells Claude to ask the user:

- What type of research is it? The options listed are interviews, surveys, usability tests, analytics, support tickets and sales call notes.
- How many sources or participants are there?
- Is a specific question or hypothesis being investigated?
- What decisions will the research inform?

The folder itself may settle the first two. The hypothesis and the pending decisions are the ones to raise with her manager.